**Before deleting instructions to save money: four checks**

Suppose a Claude-powered coding agent has a long, dated opener and the goal is a lower bill at equal or better eval quality. With the model already fixed, work through these checks before treating deletion as the fix.

**1. Is the case for savings an audit or a measurement?**
An audit lists a prompt's faults without pricing them. One opener required plan files, re-reading after every edit and a full test suite after every change. Cleaning it was predicted to cut cost by ~32%, and the actual saving was nothing.

**2. Which instructions does the model follow?**
Run an engagement census: for each instruction, count the runs in which it was obeyed. The count separates dead text from working scaffolding. It cannot identify which instructions are expensive, which takes a cost measurement.

**3. What sets the cost of a run?**
If turn count and context growth bind it, a shorter opener will not move the bill. In the case above, the deleted text included a forced-reasoning ritual that was ignored completely and a plan-file instruction followed in 17 of 20 runs. Neither removal produced savings, so even the obeyed text was not the source of the cost.

**4. What result would end the effort?**
Name a cost bar in writing before the cleanup round and treat it as a falsifier. If the cleaned prompt does not come in under the bar, record that the prompt lever is exhausted for this app and close it, with no further editing rounds.

The figures here come from one measured case, so re-measure on the app's own eval.